**Worked example: saving and reloading a Claude agent's reasoning between turns**

A stock-keeping agent on the Claude API uses thinking (reasoning before answering) with tool use. It reasons between tool calls and carries that reasoning into the next turn, the pattern that Anthropic demonstrates with a small inventory agent. A user asks about one item, leaves, and returns with a follow-up, so the history has to be stored.

Step one is to save each assistant turn whole. This plain Python works on content blocks held as dictionaries:

```python
import json

def save_turn(messages, content):
    messages.append({"role": "assistant", "content": content})
    return json.dumps(messages)

def answer_text(content):
    return "".join(b["text"] for b in content if b["type"] == "text")
```

`save_turn` filters nothing. The content can include `thinking` blocks, each with a signature and possibly a summary, and `redacted_thinking` blocks. Both kinds return to Claude as the tool loop continues and on later turns. An empty thinking block with a signature is valid and goes back like any other. `answer_text` selects by `type`, because a response with thinking starts with a `thinking` block and `content[0]` has no `text` field.

Step two is to reload the history without altering it. These storage mistakes each produce a 400 `invalid_request_error`:

- A signature cut short, changed, or sent empty returns ``Invalid `signature` in `thinking` block``.
- A block rebuilt without its signature returns `thinking.signature: Field required`. Thinking blocks can't be written by hand.
- A block placed in a `user` message returns ``thinking blocks may only be in `assistant` messages``.

Step three is to check the model. Claude models differ in which earlier thinking blocks they keep, so the reasoning that survives into the follow-up depends on the model that the agent calls.